A consultant is deploying an agent demo into a client's AWS account that already has a network, a role and a user set up, and he wants to reuse them. The CDK stack of Anthropic's archived riv2025-long-horizon-coding-agent-demo has context variables for this, passed as `--context key=value`.

- `vpcId` uses an existing VPC. Without it, the deploy creates a new one.
- `agentCoreRoleName` names an existing IAM role for AgentCore and has no default.
- `githubActionsUserName` names an existing IAM user for GitHub Actions and has no default.
- `agentRuntimeId` gives the AgentCore runtime ID for log group config, with the placeholder `YOUR_AGENT_RUNTIME_ID` as its default.

The role name needs care. It must match the container's execution role, `claude-code-agentcore-role`; with the wrong name, the Secrets Manager, SSM and CloudWatch policies attach to the wrong role and the container silently crashes.